**Q: Is there a known-good order of includes for `main.cpp` in a Zoom Windows SDK app?**

A: The Zoom plugin in Anthropic's knowledge-work-plugins repository provides a template in its Windows build-errors guide. `<windows.h>` goes first, then `<cstdint>` and the other standard headers. The SDK headers follow in a fixed order, with the audio interface ahead of the participants interface. Third-party libraries such as `<json/json.h>` come next, and your own headers go last.

```cpp
// main.cpp
#include <windows.h>
#include <cstdint>
#include <iostream>
#include <fstream>
#include <string>
#include <thread>
#include <chrono>

// Zoom SDK headers - ORDER MATTERS!
#include <zoom_sdk.h>
#include <auth_service_interface.h>
#include <meeting_service_interface.h>
#include <meeting_service_components/meeting_recording_interface.h>
#include <meeting_service_components/meeting_audio_interface.h>  // BEFORE participants!
#include <meeting_service_components/meeting_participants_ctrl_interface.h>
#include <rawdata/zoom_rawdata_api.h>
#include <rawdata/rawdata_renderer_interface.h>

// Third-party libraries
#include <json/json.h>

// Your headers
#include "AuthServiceEventListener.h"
#include "MeetingServiceEventListener.h"
#include "ZoomSDKRendererDelegate.h"
```